A tester at a travel booking company keeps hunting for the right version of the app to install, along with the extra files that the team's continuous integration (CI) system produced. She asks whether an AI agent can work with those builds for her.

It can through the Runway (runway.team) connector for Claude, whose listed uses include interacting with builds and buckets in Build Distro. The connector includes six tools for this:

- `create_build_bucket`
- `get_build_bucket`
- `get_bucket_build`
- `delete_build`
- `get_custom_ci_build_artifact_download`
- `get_custom_ci_build_additional_file_download`

The first two are named for creating and retrieving a build bucket, and the next two for retrieving a bucket's build and deleting a build. The last two are named for downloads of a custom CI build's artifact and its additional files, which is what the tester was searching for.